**Keeping Claude's searches to official sources**

The open web is full of forum posts and reseller pages, and an unrestricted web search from the Messages API can draw on any of them. That is a problem when only official sources will do. In a Claude Academy example, the fictional engineering consultancy Meridian wants four Canadian standards references verified, so it confines the search to two bodies that publish and certify to the standards and two government sites. The setting that confines results to named sites sits in the `web_search` tool's entry and is called `allowed_domains`.

```json
"allowed_domains": ["csagroup.org", "cwbgroup.org", "ontario.ca", "canada.ca"]
```